**Q: I'm new to the MCP Inspector web client. Where do I start, and how do I launch it so I can add and edit my own servers?**

Start on the Servers screen, which is the entry point. Each row shows a server's transport, its connection state, and a control that opens its per-server settings.

Two launch forms give you an editable list, stored in a catalog file:

```bash
mcp-inspector --web
npx @modelcontextprotocol/inspector --catalog ./mcp.json
```

The first uses the default catalog at `~/.mcp-inspector/mcp.json`, which is seeded on first launch. The second uses the file you pass to `--catalog <path>` and seeds it with the sample servers if it is missing. Launching with `--config <path>`, `--server-url <url>` or a positional command gives a list you cannot edit.